Known bugs are planted in a test repository at a ski-resort software company to score its automated reviewer. After an upgrade from an earlier model to Claude Sonnet 5, fewer planted bugs appear in the output, and a manager proposes rolling back.

That score is recall, the share of real bugs that get reported. When a code-review harness (the prompts and tooling around the model) was tuned for an earlier model, an initial recall drop on Claude Sonnet 5 is likely a harness effect and not a capability regression. Claude Sonnet 5 might investigate the code just as thoroughly and identify the bugs, then withhold findings that it judges to be below the bar the prompt states.

Before rolling back, the team should reread its review prompt for lines such as "be conservative" or "only report high-severity issues," revise them, and rerun the planted-bug test.